An agency that needs assistance from Anthropic also needs its sensitive information to stay secure during the exchange. To meet both needs, Anthropic built a dedicated, prioritized way to contact its Support team for customers of Claude for Government. Two roles are allowed to use it, namely the Claude for Government Desktop Org Admin and the Tenant Admin. Everyone else in the agency is outside this specialized support process.